**Translating older SMART on FHIR scopes**

When a token carries a scope ending in `.read`, `.write` or `.*`, a FHIR developer can convert it to current permission letters. The `.read` suffix means `.rs` (read and search), `.write` means `.cud` (create, update and delete), and `.*` means `.cruds` (all five). So `patient/Patient.read` grants the same access as `patient/Patient.rs`. These suffixes belong to SMART v1, which `smart-auth.md` in Anthropic's Claude for Healthcare plugin describes as legacy but still widely used alongside SMART v2.